**Q: I'm new to this. Our molecule has never been approved in any form. What will the clinical-trial-protocol skill go and research for us?**

A molecule like that is a new chemical entity, so the skill in Anthropic's anthropics/healthcare repository uses its NDA (New Drug Application) research track. Claude is told to search Drugs@FDA and ClinicalTrials.gov for precedents that share your condition or mechanism of action (MOA). From approved trials it extracts Phase 1/2/3 study designs for similar indications, safety database size requirements, and the number of pivotal trials required. It also collects the common primary and secondary endpoints for the indication, along with special population studies: pediatric, geriatric, and renal or hepatic impairment.